After Ben, an IT generalist at an accounting firm, pushed a profile that only chose a release channel for Claude Desktop, a partner reported that the proxy she had entered locally no longer seemed to be used.

That follows from how update keys work in a managed profile. In Claude Desktop 18.19841.0 or later, when the profile sets any of `disableAutoUpdates`, `releaseChannel`, `autoUpdaterEnforcementHours` or `autoUpdaterIdleRestartHours`, the app takes all of these from the profile alone:

* `disableAutoUpdates`
* `releaseChannel`
* `updateViaUpdatesHost`
* `egressProxyUrl`
* `egressProxyPacUrl`
* `relaunchEnforcementHours`

Values for them in the local configuration, a bootstrap server or the Enterprise Admin Console are ignored, and any that the profile leaves out take their defaults. Ben's `releaseChannel` displaced the partner's local proxy, so he adds `egressProxyUrl` or `egressProxyPacUrl` to the profile. Earlier versions treated most such keys as one group.